An organization that hasn't been verified through one of Anthropic's verification programs, such as the Cyber Verification Program, can't use Claude Mythos 5.2 (`claude-mythos-5-2`). To ask for access, it either contacts its Anthropic account team or submits an application to whichever verification program covers its use case. The restriction concerns who may use the model and not what the model can do, because Claude Fable 5.2 has the same capabilities.